An engineer on a code-review bot that calls the Claude API compares Monday's timing for the old setup with Wednesday's timing for a new one, and writes down a single number of seconds. A colleague asks whether review quality held up and what each review now costs. The notes have no answer.

A measured latency search reports results differently. It runs in passes: each pass runs a set of configurations over the same eval tasks, interleaved, and the baseline (the current setup) is always among them. The Result column of the options table then gives, in order:

1. the ratio to the baseline from that same pass, with its interval;
2. quality;
3. cost per task.

For the bot, the engineer runs old and new setups together in one pass, computes the ratio against that pass's baseline, and fills in all three parts of the cell.